Marisol, a marketing writer, sends a prompt in her company's Claude Enterprise account and gets back a message explaining that the request was blocked, with no answer from Claude. She asks the help desk two things: did Claude read what she typed, and who wrote the explanation?

Her company uses inference hooks, a Claude Enterprise feature that passes each governed prompt to an AI security server, run by the company or its security vendor, for an allow or deny verdict before inference starts. The server denied her request. A denied request never reaches the model, so Claude did not process her text. The explanation on her screen is the reason that the security server gave, which is shown to the person who sent the request. The help desk can point her to whoever runs that server.